A people manager at a software company emails employment counsel a rewritten dress code with no markup, and counsel cannot tell which words actually moved. The first two steps of the handbook-updates skill in Anthropic's employment-legal plugin address that. In Step 1, the skill tells Claude to establish which handbook section is changing, what the new language is, and why: a legal requirement, a policy decision or cleanup. In Step 2, Claude is told to read the current handbook section and show the diff, with old language marked `-` and new language marked `+`:

```diff
- [old language]
+ [new language]
```

Counsel supplies the rewritten text and the reason for it, and the diff appears under the "Change" heading of the skill's output, ahead of the cross-reference and state supplement tables.